A moving company quotes jobs with an assistant built on Claude Platform, and its developer wants the production workspace's data encrypted with a key the company controls. The key exists, but the workspace won't accept it. The organization uses legacy zero data retention, known as Legacy ZDR.

That retention arrangement is the obstacle. A customer-managed encryption key (CMEK) needs a workspace that retains data, so an organization on Legacy ZDR can't attach one until the workspace's retention changes. Creating a second key or rewriting the first key's policy leaves that requirement unmet.

The order of work is retention first and key second. The developer switches the production workspace to **Standard data retention**, then attaches the CMEK key to it.